**User profiles and zero data retention for end customers**

Some companies that build on Claude can offer zero data retention (ZDR) on certain models to their own customers, called end customers. Offering it in promptable offerings requires accepting terms and checking which end customers are eligible. User profiles take part in this arrangement, because requests for end customers carry a user profile ID. The two features still have separate rules.

**Profiles don't depend on the terms.** A company can create user profiles and send their IDs on requests without accepting the Platform Zero Data Retention terms. The reverse limit also holds: having a user profile doesn't make an end customer eligible for ZDR.

**ZDR doesn't extend to the profiles.** Eligible end customers get ZDR for their requests on the models that the terms cover. The user profiles themselves fall outside it, so a description of the offering shouldn't present them as covered.

**On Amazon Bedrock, the ID goes in the request body.** ZDR there applies to a whole AWS account. When a company sends an eligible end customer's request to the account that has ZDR, the body includes that customer's user profile ID.

**The announcement comes last.** On Amazon Bedrock, setup ends in a fixed order. The company asks its Anthropic account team to confirm that ZDR is on, and then it moves the traffic of eligible end customers to the account. End customers shouldn't hear that ZDR applies before that point, even if the terms are accepted, the account is opted in, and their profiles already exist.